Losing the secret your code uses for the Claude API means making a replacement, because you can't go back and view the complete value again. It appears in full just once, at creation. To avoid the loss, copy it right away into safe storage, for example a secrets manager. This one-time display is how the Claude Console handles every new Developer API key.